A mobile developer named Tomás wants the plugin catalog that a conference speaker shared. Inside a Claude Code session he runs `/plugin marketplace add`, and this comes back:

```text
Marketplace source '<source>' is blocked by enterprise policy
```

A marketplace is a catalog that Claude Code installs plugins from, and `<source>` stands for the location Tomás passed. The same line can appear on a marketplace `update` or on a plugin install. It means his administrator set `blockedMarketplaces` or `strictKnownMarketplaces` in managed settings, and this particular source isn't permitted.

Tomás has two ways forward. He can ask the administrator to allow the speaker's source. Or, where the message lists allowed sources, he can add one of those as his marketplace.